Two colleagues building a real-estate listing writer disagree about whether less reasoning hurts quality. One ran last week's prompt at a high setting; the other ran a reworded prompt at a low setting on a different Claude model. Their numbers differ, but nobody can say which change caused it.

A fair effort sweep on the Claude API removes that ambiguity. Effort scales thinking and tool-call depth without changing the model, and a sweep replays the same sample requests at each effort level. The requests for each setting must be byte-identical except for `output_config.effort`, and the same model is used throughout.

In practice, they should freeze one set of sample requests, pick one model that exposes the effort parameter, and have the test script alter only `output_config.effort`. The reworded prompt and the other model become separate experiments, each tried as its own single change.